**We enabled SPIRE's `aws_s3` BundlePublisher, so Anthropic now picks up our new keys from the bucket, right?**

Not by itself. A SPIRE Server BundlePublisher plugin handles one half of the job: with `format = "jwks"`, it pushes the JWT signing keys to external storage at every rotation. The plugins `aws_s3`, `gcp_cloudstorage` and `k8s_configmap` are all suitable for this.

The other half is yours. After each push, update the inline keys on your Anthropic federation issuer through the Admin API, adding the new key and removing superseded ones once their tokens have expired.

Together, the two halves let you automate JWKS (JSON Web Key Set) updates for Workload Identity Federation without exposing a public discovery endpoint.